**Q: So the S&P Global Corp Dev tear sheet should read like a sober evaluation rather than a case for doing the deal?**

That's right. The Corporate Development (Corp Dev) template of the S&P Global plugin's tear-sheet skill asks for a tone that is analytical and evaluative, not promotional. In its words, "This isn't a pitch — it's an assessment." The document is written for an internal Corp Dev team assessing a potential acquisition. The template, in the anthropics/financial-services repository, contrasts it with the skill's IB/M&A profile, which tells a strategic story for a pitch, whereas the Corp Dev profile is an analytical document focused on strategic fit.